**I've used the TypeScript `messages.parse()` helper for a while. Any reason not to keep it once I add web search to the request?**

Yes: it reads the wrong end of the response for that case. The structured outputs parse helpers in the Claude API's Python and TypeScript SDKs take the first `text` block. When JSON outputs (`output_config.format`, a schema for Claude's response) are combined with server tools such as web search, the JSON you want is in the last `text` block. An earlier block may contain text or JSON that Claude wrote around the tool call, and the helper could pick that up.

For requests that include server tools, call `client.messages.create()` in either language. Then find the last `text` block in the response yourself and parse the JSON from it.